Tomás, a mobile engineer at a food delivery company, is about to ship a new checkout screen. He wants a switch that turns the screen on or off, and he would like to set it up and later remove it while working in Claude.

Such a switch is a feature flag, and the Wingify plugin for Claude manages feature flags through tools whose names start with `fe_`. Two tools create a flag: `fe_create_feature_flag_tool` and `fe_create_feature_flag_with_defaults_tool`. To look at flags, Wingify provides `fe_get_feature_flag_tool` for one flag and `fe_list_feature_flags_tool` for a listing. Changes go through `fe_update_feature_flag_tool`, switching goes through `fe_toggle_feature_flag_tool`, and when Tomás retires the checkout flag, `fe_delete_feature_flag_tool` is the tool for removal.